**How do I find out what `ant` supports and which flags a command takes?**

Use `--help` at two levels. Running it on the bare Anthropic CLI command lists the resources, meaning the parts of the Claude API that `ant` exposes as subcommands. Appending it to any subcommand shows the flags of that subcommand.

```sh
ant --help                    # lists resources
ant messages create --help    # flags for creating a message
ant beta:agents list --help   # flags for listing agents (beta)
```

A practical order is to begin with `ant --help`, pick out the resource you need, and then add `--help` to the end of the specific command you plan to run. This works for beta resources under the `beta:` prefix as well as for the others.